Femi's first attempt treated any message starting with "no" as a rejection, so "no rush, finish the tests first" never reached Claude. He builds firmware and steers Claude Code from a chat bridge he wrote in TypeScript.

That bridge is a channel, an MCP server that pushes messages into a Claude Code session, and it uses permission relay to answer tool approval prompts remotely. A tighter pattern separates verdicts from conversation:

```ts
const PERMISSION_REPLY_RE = /^\s*(y|yes|n|no)\s+([a-km-z]{5})\s*$/i
```

It matches `y abcde`, `yes abcde`, `n abcde` and `no abcde`. The `[a-km-z]{5}` part is the request ID format Claude Code generates: five lowercase letters, never `l`. Text that doesn't match continues to Claude as normal chat. Femi runs the check only after gating on the sender, because anyone who can reply could otherwise approve tool use. Channels are in research preview, and Team and Enterprise organizations must enable them explicitly.